Gregor administers the network of a manufacturing company whose proxy authenticates users with Kerberos. An engineering team wants Claude Code, and one developer has already tried putting his username and password into the proxy address, which is the form meant for basic authentication:

```bash
export HTTPS_PROXY=http://username:password@proxy.example.com:8080
```

Gregor's proxy asks for something else. For proxies that require advanced authentication, such as NTLM or Kerberos, the suggested approach for Claude Code is to use an LLM gateway service that supports the authentication method in question. When Gregor compares gateway services, the deciding question is whether a candidate supports Kerberos, the method his proxy demands. An administrator whose proxy relies on NTLM would make the same check for NTLM.